Suppose that a role ARN arrives in a chat message or an email while someone is preparing an AWS KMS key for Claude's customer-managed encryption keys (CMEK) feature. That ARN must not be used. Anthropic gets access to the key through a grant in the key policy to its IAM role, and the only acceptable ARN is the one published in Anthropic's documentation. The published role is `arn:aws:iam::915198916910:role/anthropic-cmek-client-us`.